Whether spans are reaching an Anthropic telemetry destination can be checked through three fields. A null `last_success_at` means no delivery has succeeded yet. A null `last_error` means no delivery has failed yet, and `last_error_at` stays null until the first failure. Together they report the most recent span delivery results, and they sit under `items.delivery_health.traces` in the Anthropic Terraform provider's `anthropic_telemetry_destinations` data source.